**Planning to enable every trimming feature Claude offers in one deploy. Any downside?**

Quality is rarely the risk, since removing tokens that never influence the answer seldom hurts Claude's output. Cost is the part to verify. Not every lever saved money when Anthropic measured it: context editing, which clears stale tool results, added 73% to a short 20-issue triage run on an earlier model without preserved thinking.

The levers also interact with the prompt cache and with one another. The cache is a byte-exact prefix match, so a change that trims tokens can also invalidate cached content. Judge each change by its net effect, and use cache diagnostics, which shows where a prefix diverged, to confirm that your cached prefix survived it.